**Since the Safety Case bucket is optional on Claude Platform, we'll still get Safety Cases some other way if we skip it, right?**

Only under one condition. On Claude Platform, **Safety Case and Transcript storage** is an optional setting on a workspace's **Enterprise Frontier Safeguards** card, and it sets where Anthropic sends Transcripts and Safety Cases. If no bucket is selected there, your team gets Safety Cases only if your organization has access to the Safety Cases API.

With neither a bucket under that setting nor that API access, Safety Cases don't reach your team. Confirm whether your organization has the access before you leave the setting without a bucket. Enterprise Frontier Safeguards is in beta.